Claude can recover from a failed shell command or file edit when the application reports what went wrong. For example, a text editor `str_replace` call that finds no match produces an error, and the message describing it should travel back to Claude. The Claude API's bash and text editor tools share one format for this report, a tool result flagged with `is_error`: `{"type": "tool_result", "tool_use_id": "...", "content": "<error text>", "is_error": true}`.